Writing a runbook for a secondhand bookstore's stock-lookup server, Tomás wants to list which credential chores fall to a person and which to software.

MCP tunnels on Claude Platform (research preview) involve three such chores: obtaining the tunnel token, generating a certificate authority (CA) plus a server certificate, and registering that CA with Anthropic. Who performs them depends on the install flow.

With programmatic access, which requires an OIDC identity provider on the host, the setup component handles all three using Workload Identity Federation. His runbook line would be `docker compose run --rm setup`.

In the manual flow, Tomás does each one himself. He starts from a tunnel created in the Claude Console, gets the token there, generates the CA and server certificate, and registers the CA in the Console. That host also needs `openssl` 1.1.1 or later, alongside Docker and Docker Compose.